Nightly backups for a hiking-trip planner take longer every month. The culprit is the assistant's notes: one enormous gear file, plus itineraries for trips that nobody has opened since last season.

The planner uses the Claude memory tool, which operates client-side. Claude requests file operations and the application executes each one, so keeping storage under control is the developer's responsibility. Three safeguards apply:

- Track the size of each memory file.
- Cap how large a file can grow.
- Periodically delete memory files that have not been accessed in a long time.

The developer can check the size limit in the handler before `create`, `insert` and `str_replace` write, and refuse with a tool result that has `is_error` set to `true`. A scheduled cleanup job based on last access removes the forgotten itineraries.